**We moved our Agent SDK app to Claude Opus 5 and it spawns way more subagents. Which settings should we look at?**

That's expected: Claude Opus 5 hands work to subagents more readily than earlier models, so the Claude Agent SDK's three subagent limits matter most on Opus 5 queries. `CLAUDE_CODE_MAX_SUBAGENT_SPAWN_DEPTH` caps nesting (default `3` layers below the main agent), `CLAUDE_CODE_MAX_CONCURRENT_SUBAGENTS` caps simultaneous subagents (default up to `64`), and `max_budget_usd` (Python) or `maxBudgetUsd` (TypeScript) caps spend, with no limit by default.

```python
options = ClaudeAgentOptions(
    env={
        "CLAUDE_CODE_MAX_SUBAGENT_SPAWN_DEPTH": "1",
        "CLAUDE_CODE_MAX_CONCURRENT_SUBAGENTS": "5",
    },
    max_budget_usd=5.0,
)
```

This behavior needs TypeScript SDK v0.3.219 or Python SDK v0.2.127 and later; on earlier releases some limits are missing or default differently.